The Zoom Video SDK UI Toolkit, Zoom's ready-made video interface for web apps, needs React 18 specifically. React 17 and React 19 do not meet the requirement, according to the common gotchas in the Zoom plugin's pre-built video UI guide, part of Anthropic's knowledge-work-plugins repository. The guide's install steps add React 18 as a required peer dependency next to the toolkit package.

```bash
npm install @zoom/videosdk-zoom-ui-toolkit
npm install react@18 react-dom@18  # Required peer dependency
```